**The ends of the effort range on Claude Fable 5.1**

Effort on Claude Fable 5.1 runs from `low` through `medium`, `high`, and `xhigh` to `max`, and each end brings a side effect. At `low`, the model calls search and retrieval tools less often and may answer from memory. At `xhigh` and `max`, it can think for longer before writing a long deliverable, so the request may take a long time or hit `max_tokens`. Leave room for the output when you use those two upper levels.